The limit of 1,000 that applies to a dynamic workflow run in Claude Managed Agents (beta) deserves a check whenever the system prompt combines one agent per item with a reviewer for each item. Review adds about one more agent per item, and items that fail review are redone and reviewed again. If a job with reviews could go over the limit, change the prompt so that each agent takes several items instead of one, for example "In a run, give each agent five contracts."